An existing Anthropic commitment was used to expand Snowflake capacity in two cases described by Anthropic's enterprise announcements on Sep 23, 2026, and a third case involved a Vercel plan expanded through Claude Marketplace. The two Snowflake customers were Power Digital and ThoughtSpot, and the company that enlarged its Vercel plan was CodeRabbit.